Claude Models on Google Cloud (Anthropic managed) turns on streaming through one field in the request body:

```json
"stream": true
```

Claude Models on Google Cloud (Google managed) handles streaming differently, through a separate endpoint whose URL ends in `:streamRawPredict`. Code that moves between the two offerings therefore deals with a body setting on the Anthropic-operated side and a distinct endpoint on the Google-operated side.